`client.beta.messages.parse()` is a structured-output helper in the `anthropic` Python SDK 1.x that accepts a type, such as a Pydantic model, as its `output_format` argument. When the schema comes from such a model, this helper is usually the better choice over calling `model_json_schema()` and sending the resulting dict through `output_config` on `client.beta.messages.create()`.

```python
# Works (Order is a Pydantic model)
client.beta.messages.create(..., output_config={"format": {"type": "json_schema", "schema": Order.model_json_schema()}})

# Usually better
client.beta.messages.parse(..., output_format=Order)
```